# Reference card: packages and namespaces for MCP and batch code

Code that combines the Anthropic TypeScript SDK with a Model Context Protocol (MCP) server draws on two packages, and its calls fall under different namespaces.

| Job | Call | Origin |
|---|---|---|
| Start a local server connection | `new StdioClientTransport(...)` | `@modelcontextprotocol/sdk/client/stdio.js` |
| Create the MCP client | `new Client(...)` | `@modelcontextprotocol/sdk/client/index.js` |
| Convert prompts and tools | `mcpMessages`, `mcpTools` | `@anthropic-ai/sdk/helpers/beta/mcp` |
| Send a converted prompt | `create()` | `anthropic.beta.messages` |
| Run converted tools | `toolRunner()` | `anthropic.beta.messages` |
| Submit a batch | `create()` | `anthropic.messages.batches` |

The MCP package makes the connection:

```typescript
const transport = new StdioClientTransport({ command: "mcp-server", args: [] });
const mcpClient = new Client({ name: "my-client", version: "1.0.0" });
await mcpClient.connect(transport);
```

Prompts and tools then follow one pattern: fetch from the MCP client, convert with a helper, and pass to a beta method of the Anthropic client, named `anthropic` here.

```typescript
const { messages } = await mcpClient.getPrompt({ name: "my-prompt" });
await anthropic.beta.messages.create({
  model: "claude-opus-5-6",
  max_tokens: 1024,
  messages: mcpMessages(messages)
});

const { tools } = await mcpClient.listTools();
await anthropic.beta.messages.toolRunner({
  model: "claude-opus-5-6",
  max_tokens: 1024,
  messages: [{ role: "user", content: "Use the available tools" }],
  tools: mcpTools(tools, mcpClient)
});
```

Batch processing has no `beta` in its path. It accepts a `requests` array whose objects each pair an identifier, `custom_id`, with `params`, the same fields that a standard Messages API request takes.

```typescript
await anthropic.messages.batches.create({
  requests: [
    {
      custom_id: "my-first-request",
      params: {
        model: "claude-opus-5-6",
        max_tokens: 1024,
        messages: [{ role: "user", content: "Hello, world" }]
      }
    }
  ]
});
```